The `--profile <name>` option on `ant auth login` is the starting point for multi-workspace use of `ant`, the Anthropic CLI, where the rule is one named profile (a saved Claude API login) per workspace. A profile that doesn't exist yet is created by the login. The browser then offers an org/workspace picker, unless `--workspace-id` supplies the workspace and binds the profile to it directly.

```sh
ant auth login --profile <name>                              # picker in the browser
ant auth login --profile <name> --workspace-id wrkspc_01...  # no picker
```